An exact-match grader passes an output only when it equals the reference answer, so any extra words around the right number would count as a miss. A prompt can be shaped for such a grader by restricting the format of the reply. The leg-counting eval in "Building evals", the Claude Cookbook recipe of March 3, 2024, does this by ending its prompt to `claude-opus-4-8` with "Return just the number of legs as an integer and nothing else." It is the recipe's example of code-based grading.